Two developers at a tutoring startup are stuck on the same branch. It builds on Dmitri's laptop, but on Amara's the compiler rejects his new code that calls Claude through Amazon Bedrock. Comparing installs, they see that Amara has version 1.0.0 of the SDK and Dmitri has 1.1.0.

Dmitri's code relies on message threads. Anthropic's TypeScript Bedrock SDK, `@anthropic-ai/bedrock-sdk`, added support for message threads in version 1.1.0, released on 2026-10-22, one day after 1.0.0. Amara needs to update the package to 1.1.0 or later, and the team should record that minimum in the project's dependencies.

Any teammate still on a 0.x release has a bigger step to take. Reaching 1.1.0 from there includes version 1.0.0 (2026-10-21), whose support for API version 2026-10-21 was marked as a breaking change.